The data-sources reference (`data_sources.md`) of the growth-pulse skill, in Anthropic's Small Business plugin, defines four funnel metrics computed from HubSpot. Win rate is deals closed-won divided by deals resolved. Cycle time is the median number of days from create to close, counting won deals only. Stalled deals are those with no activity in 14+ days, or with a close date in the past while still open. Response speed is the time from contact creation to first logged activity.